**Ruby SDK v2: do hash messages need rewriting?**

*I heard message types changed in the new Claude Ruby SDK. All our messages are plain hashes. Are we in for a big rewrite?*

No, messages written as hashes stay as they are. The change in v2 of the Ruby SDK, which uses Claude API version `2026-10-21`, concerns the classes. `Anthropic::MessageParam` is now a union with one class per role: `Anthropic::UserMessageParam`, `Anthropic::AssistantMessageParam`, and `Anthropic::SystemMessageParam`. On the beta side, `Anthropic::Beta::BetaMessageParam` is a union of its own three classes in the same way. The code to review is whatever builds or inspects instances of these classes, or names them as types.